**Annotated code: a Python helper that strips invalidated Claude thinking blocks**

Claude Fable 5.2, Mythos 5.2, Fable 5.1, Mythos 5.1, Opus 5.6, Sonnet 5.6 and Opus 5.5 can reject a replayed thinking block when the system prompt, tools or an earlier message changed after the block was produced. The Claude API's 400 reads ``messages.N.content.M: Invalid `signature` in `thinking` block. The block is bound to a different conversation. Remove the block, or set `thinking.block_binding.prefix_mismatch_behavior` to "drop_block".`` Up to two sentences can follow: one names the beta header if it was missing, and an optional one names the first changed message. Match on a phrase, not on the whole string.

```python
def is_history_edit(error_message):
    return "bound to a different conversation" in error_message

def strip_thinking(messages, n, m):
    roles = [msg["role"] for msg in messages]
    strip_all = "system" in roles or any(
        a == b for a, b in zip(roles, roles[1:]))
    result = []
    for i, msg in enumerate(messages):
        content = msg["content"]
        if isinstance(content, list):
            content = [
                block for j, block in enumerate(content)
                if not (block["type"] == "thinking"
                        and (strip_all or (i, j) >= (n, m)))
            ]
        result.append({**msg, "content": content})
    return result
```

**The cut point.** `(i, j) >= (n, m)` removes the block named by `messages.N.content.M` and all later thinking blocks. Earlier ones stay.

**The override.** `strip_all` handles the exception. A history containing `role: "system"` messages, or two consecutive messages with the same role, must lose every thinking block.

**The guard.** `is_history_edit` separates two errors with the same opening clause. Without the "bound to a different conversation" sentence, the signature was tampered with. That is a 400 under any `prefix_mismatch_behavior` value, `"drop_block"` included.

Retry once with the stripped list, then repair whatever edited the history.